Building an internal dashboard, Léa adds a "show more" button under her table of Claude API vaults. Her first attempt counts upward, sending 2, then 3, as if the pages were numbered.

The beta List Vaults endpoint, `GET /v1/vaults`, pages with tokens instead. The first request leaves out the `page` query parameter and receives the first page. That response includes a `next_page` value, and the following request passes that value as `page`:

```bash
curl "https://api.anthropic.com/v1/vaults?page=page_MjAyNS0wNS0xNFQwMDowMDowMFo=" \
    -H 'anthropic-version: 2026-10-21' \
    -H 'anthropic-beta: managed-agents-2026-04-01' \
    -H "Authorization: Bearer $ANTHROPIC_API_KEY"
```

Here the token is a sample; the real one comes from the previous response. Léa's button should store the latest `next_page` string and send it on the next click.